**`to` and `id` in a Claude Tag `import` block**

An `import` block stands in for a resource block when a Slack channel is already set up in Claude Tag (beta, Claude Enterprise only), and it preserves the stored settings. `to` is the Terraform address, and `id` is the channel's `slch_` ID, not Slack's own:

```hcl
import {
  to = anthropic_beta_claude_tag_slack_channel.incidents
  id = "slch_011CZkZmRt4vNq8sHbYw2KdX"
}
```

For a workspace, `to` takes an `anthropic_beta_claude_tag_slack_workspace` address, and `id` takes the `slws_` ID from List Slack Workspaces.